When accruals, fixed asset entries, prepaids or payroll entries need to be drawn up with proper debits and credits, the Finance plugin for Claude offers a dedicated command for the job:

```
/journal-entry
```

The plugin's marketplace listing presents this command as the way to prepare those entries. It also warns that a qualified financial professional should check the results before they go into reporting or filings.